On a shared call, the IT lead of a catering company uploads a new authority file while a developer holds his finger over the deploy command. They want Claude reading the menu costing database as soon as the upload shows on screen.

One short pause belongs between those two actions. After an Owner adds a certificate authority (CA) to an MCP tunnel in Claude Enterprise with **Add certificate**, and the fingerprints have been compared, the developer waits 1 minute before deploying. A new CA can take time to apply, and requests fail unless the CA behind the server certificate is active on the tunnel. Once the minute has passed, he continues with the task he started, such as checking and deploying the server certificate that he issued from that CA.